**Q: I assumed Claude Code data sharing shows up in the Compliance API feed as one "updated" event with an on/off flag, but I can't work out the name to filter by. What is it?**

The Claude Compliance API uses two activity types for this, one per direction. `org_claude_code_data_sharing_disabled` records that the organization's Claude Code data sharing was disabled, and `org_claude_code_data_sharing_enabled` records that it was enabled. To see both directions, pass both types to the activity feed:

```
GET /v1/compliance/activities?activity_types[]=org_claude_code_data_sharing_disabled&activity_types[]=org_claude_code_data_sharing_enabled
```

Both record types have an `actor`, plus `current_value` and `previous_value`. The two value fields are optional and typed as boolean or null, so they may be absent or empty on a given record.